A headline for the month, the most active day, and the peak hour are the three items visible on the phone screen that Anthropic used to illustrate one of its Claude changelog entries. They belong to a feature that shows users how they work with Claude each month. The feature displayed on that phone is Claude's monthly recap, whose arrival in the iPhone and Android apps the entry announced.